An infrastructure administrator at a logistics firm scripts his organization's Anthropic setup in Python. He wants the script to manage where telemetry is sent and to try out a destination, but his installed SDK is version 1.13.0.

He needs the Anthropic Python SDK at version 1.14.0 (2026-10-14) or later. That release added telemetry destinations to the Admin API together with a telemetry destination test endpoint. It also added `execution_identity` to Managed Agents agents and the `organization_type_not_supported` error to spend limit lists, so his code that lists spend limits has one more error to handle.

A later release affects the same code. Version 2.22.0 (2026-12-16) added support for telemetry destinations outside beta and removed deprecated fields from the beta resource. For example, the API's response to a delete has `telemetry_destination_id` instead of `id`.